**Q: Chasing a slow tool call in a Claude trace. Do all tools land at the same level of the span tree?**

They land in two different places, depending on who runs the tool.

When the Claude API runs it, which covers server tools like web search and MCP connector tools, the API adds a tool span beneath the request's server span. A web search shows up as `anthropic.tool_use web_search`.

A custom tool is run in your application by the Messages tool runner, the Anthropic SDK helper that executes your tools and sends Claude the results. Its span comes from the SDK, has a name like `anthropic.custom_tool_use get_weather`, and sits directly under `anthropic.messages.tool_runner`, after the request that asked for the tool and before the request that carries its result. That span needs SDK tracing to be set up.